Working with HighQ iSheets from Claude relies on six tools. Two list the iSheets themselves, `list_isheets` and `list_isheets_with_configuration`. Columns and views have `list_isheet_columns` and `list_isheet_views`, audit events have `list_isheet_audit_events`, and items are searched with `search_isheet_items`. All six belong to HighQ, the Claude marketplace plugin that connects Claude to the matters a team already manages in HighQ.